**Q: I assumed the pay-transparency check in the employment-legal plugin compares the offer against the salary range in the job ad. Is that right?**

Yes, provided the jurisdiction requires a range. The hiring-review skill in Anthropic's employment-legal plugin (repository anthropics/claude-for-legal) frames pay transparency as two questions. The first is whether the jurisdiction where the hire will work requires a salary range in the job posting. If it does, the second is whether this particular offer falls within the range that was posted. Claude is told to research the current rule, including any recent amendments or new enforcement guidance, and to cite primary sources and verify that they are current.